**Did the tool runner lose compaction altogether in Python 1.0.0?**

*Someone on my team says upgrading the Claude Python SDK means no more compaction in the tool runner. True?*

Only partly. What was removed is the runner's old client-side compaction option. It is gone from Python SDK 1.0.0, and from the TypeScript and Ruby releases that send API version `2026-10-21`.

The tool runner (beta) still supports compaction in two ways. One is server-side: the beta `compact-2026-01-12` with a `compact_20260112` edit in `context_management`. The other is on demand before the next turn: `compact_before_next_turn()` in `anthropic` 1.7.0 and later, or `compactBeforeNextTurn()` in `@anthropic-ai/sdk` 0.127.0 and later, both under the beta `compact-2026-09-04`. Replace the old option with one of these when you upgrade.